Arjun measured a single Claude Code session at a peak of 300 processes and threads, and set his container's cap to 300. With four sessions running together, commands started failing.

The cap has to cover every session that shares it. For runners in a Claude Code self-hosted environment, in public beta on Team and Enterprise plans, the sizing goes like this. For one runner's Pod, container, or unit, multiply the peak by the runner's `--capacity`, the number of sessions it runs at once. For a limit shared by several runners, multiply by the sum of their capacities. Then add the peak of anything else under the same limit, such as another container in the Pod, and set the limit above the total.

At `--capacity 4`, Arjun's sessions need 1,200. Going higher leaves room for heavier builds, while staying lower stops a fork bomb sooner.